# How to Turn Survey Data into a Report Package with Claude

Claude's file creation feature, which produces working files directly, can read a complex dataset and return several coordinated outputs that tell one consistent story. These steps use a CSV holding hundreds of survey responses.

1. **Provide the CSV** and ask for three deliverables by format:
   - a PowerPoint with key findings and visualizations,
   - a PDF report with an executive summary and recommendations,
   - an Excel workbook with organized raw data and analysis tabs.

2. **Open the files.** Each keeps professional formatting and opens directly in Office or Google Workspace.

3. **Request extra charts where needed.** Claude can plot graphs with matplotlib from a plain-language prompt. A prompt for revenue data shows the level of detail that you can adapt to survey results:

   ```
   Plot monthly revenue for Q3 2024 using matplotlib. add a trend line and highlight the highest month.
   ```

4. **Add a GIF to the deck if it helps.** Claude can create one, such as a graph of revenue growth built from an Excel file, and place it in the presentation.

5. **Polish the slides yourself.** Whether Claude builds a deck from documents, research or notes, it provides the start. You then edit the PowerPoint directly to format and finalize it.

6. **Watermark before sending to clients.** Claude can batch add images to a range of file types, so uploading the slides and asking for a watermark returns watermarked versions.